**Q: Which embedding model for the search keywords in the Pinecone RAG cookbook, and what call?**

Voyage AI's `voyage-2`. An embedding is the vector form of a text that the index searches against. The Claude Cookbook's Pinecone retrieval-augmented generation (RAG) tutorial, published February 18, 2024 for claude-2.1, embeds each keyword in Python with its Voyage AI client, `vo`:

```python
query_embed = vo.embed([keyword], model="voyage-2", input_type="query")
```

The keyword goes in as a one-item list, and `input_type` is set to `"query"`. This is the same model the Pinecone index was built for: the tutorial created the index with `dimension=1024`, the dimensionality of voyage-2 embeddings. The resulting vector is read from `query_embed.embeddings` and passed to the Pinecone query.